The brand-style skill is part of Anthropic's Small Business plugin, published in the GitHub repository anthropics/knowledge-work-plugins. It sets and updates two things for a business owner: the brand look and the preferences for how outputs are delivered. Every page and document the plugin produces then follows those settings automatically. On first setup, brand-style runs inside the plugin's onboarding skill, `smb-onboard`. After that it works on its own as a standalone skill.